Speed matters to a trivia-night app, so its developer looks for the off switch for reasoning after adopting Claude Sonnet 5.6 on the Messages API.

Claude Sonnet 5.6 has none: thinking can't be disabled, and a request that turns it off returns a 400 `invalid_request_error`. The model accepts only adaptive thinking, in which it determines when and how much to think. For code from Claude Sonnet 5.5, Claude Sonnet 5 or Claude Haiku 5.5, losing the switch is a main change. For code from Claude Sonnet 4.6, 4.5, 4 or Claude Haiku 4.5, the biggest change is that thinking is always on, even when a request never asks for it.

To minimize thinking, the developer omits `thinking` and sets low effort (Python SDK):

```python
response = client.messages.create(
    model="claude-sonnet-5-6",
    max_tokens=4096,
    messages=[{"role": "user", "content": "Write one geography question."}],
    output_config={"effort": "low"},
)
```